**I expected something like a plain string per batch result. Where is Claude's actual reply text in the Java object, and where's the error if it failed?**

Both sit a few calls deep. Each Message Batches API result in the Java SDK is a `MessageBatchIndividualResponse`, called `response` below. On success, `ok.message().content()` holds content blocks; `block.text()` is present for text blocks, and `text.text()` gives the string. On failure, the error comes from `failed.error().error()`, with `error()` called twice.

```java
String id = response.customId();
response.result().succeeded().ifPresent(ok ->
    ok.message().content().forEach(block ->
        block.text().ifPresent(text -> System.out.println(id + ": " + text.text()))));
response.result().errored().ifPresent(failed ->
    System.out.println(id + ": " + failed.error().error()));
```

A result can also be `canceled()` or `expired()`, so add those branches too; expired requests need resubmitting.